The effort level in Claude Code affects what stays in the prompt cache, the store of recently processed request content. On most models, each effort level has a separate cache, so changing effort in the middle of a session recomputes the entire request. This does not apply everywhere, as some models keep their cached context when the effort level changes.